Before attributed accounts can go into a Common Room segment, each matched Account record has to be traced to its organization in Common Room, and the domain is what links the two. For that lookup, the roi-attribution skill in Common Room's partner-built plugin (Anthropic's knowledge-work-plugins repository) directs Claude to call `commonroom_list_objects` with `objectType` set to `Organization`. This search by domain comes first in Step 6, ahead of creating the segment and filling it.